A bike-share operator migrates its maintenance dispatcher into a private cloud network. The hostname stays the same and works fine from office laptops, but it now answers lookups with an internal address. Status updates from the company's repair-triage agent stop at once, with no failed requests in the server logs.

Claude Managed Agents webhooks require an HTTPS URL on port 443 with a publicly resolvable hostname, and the address matters at delivery as well. If the URL resolves to a non-public IP at connect time, the endpoint is disabled immediately, and `disabled_reason` reads `auto-disabled: endpoint URL resolved to an invalid address`.

To recover, the operator makes the hostname resolve to a public IP again and re-enables the endpoint from the Console. Anything emitted while it was disabled is not replayed, so the dispatcher lists or fetches its sessions to catch up.